The status line is the one line of text that an app's UI shows while the user waits. With a streamed Messages API response, the time to update it is the arrival of `content_block_start`, the first event of a `tool_use` block, because that event already contains the tool's name. The line should describe the chosen tool in words the user understands, so a call to `lookup_project_status` might be shown as "Looking up project...".